**Category keywords: calendar, email, design and analytics**

The category-to-keywords mapping of the cowork-plugin-customizer skill, in Anthropic's anthropics/knowledge-work-plugins repository, gives the search terms to use with `search_mcp_registry`, the tool that finds connectors in the MCP directory. It includes these four entries:

- `calendar`: `["google calendar", "calendar"]`
- `email`: `["gmail", "outlook", "email"]`
- `design-graphics`: `["figma", "sketch", "design"]`
- `analytics-bi`: `["datadog", "grafana", "analytics"]`